Results from `/claude-api latency-optimize`, a workflow in the claude-api skill, never present seconds in isolation. Quality and cost appear with the timing for the Claude API application. An extra step applies when a result depends on paying more: next to it, the workflow shows what the changes that add no cost deliver by themselves. In this usage, "adds no cost" refers to dollars only and makes no claim about answer quality.